Omar, a security researcher new to the Model Context Protocol (MCP), noticed that an MCP server can cause side effects and that a language model can decide to invoke tools. He started drafting two vulnerability reports.

Before filing, he should read the MCP project's SECURITY.md in the `modelcontextprotocol/modelcontextprotocol` repository. It describes the trust model and names behaviors that are intentional rather than vulnerabilities: stdio command execution, denial of service by a stdio peer, server side effects, and LLM-driven tool invocation. Both of Omar's findings are on that list, so they describe MCP working as intended. The same file lists what remains in scope and says what to include in a report. If one of his later findings is in scope, he files it as a private advisory on the affected repository and never as a public issue.